Hannah clones a client's repository and finds that one of Claude Code's tools is missing there. She tries switching it back on in her personal settings, and nothing changes. The tool is the Artifact tool, and the client's `.claude/settings.json` contains this:

```json
{
  "enableArtifact": false
}
```

The setting `enableArtifact` turns the Artifact tool off with a `false` in any settings file, and no file can turn it back on. A `false` counts whether it sits in user settings (`~/.claude/settings.json`), project settings (`.claude/settings.json`), local settings (`.claude/settings.local.json`), or the managed settings an organization deploys. That is why Hannah's own file can't override the client's choice. An older key, `disableArtifact`, is deprecated; `enableArtifact` is the one to use for turning the tool off.